A nightly job on a warehouse's own server writes stock reports with Claude Models on Google Cloud (Anthropic managed), the Claude API run by Anthropic and accessed through a Google Cloud project. The developer has been handed a service account key file and is hunting for an Anthropic-prefixed environment variable to point at it.

No such variable exists, because the SDK client has no credential environment variable of its own. It obtains tokens from Application Default Credentials (ADC), so the file's path goes in ADC's variable, `GOOGLE_APPLICATION_CREDENTIALS`:

```bash
export GOOGLE_APPLICATION_CREDENTIALS=/etc/reports/key.json
```

The client then picks up the key through ADC, provided no token provider or credentials object was passed when it was created. If the team later prefers Workload Identity Federation or service account impersonation, both are supported and are configured the same way as for any Google Cloud API.